A museum's audio-guide team is sketching a question-answering kiosk on Amazon Bedrock's `bedrock-runtime` endpoint. Their wish list has four items: answers that point back to the exhibit catalogue, replies in a fixed shape the screen can render, careful reasoning on hard questions, and reuse of the catalogue text that goes out with every request.

Each wish maps to a Claude feature that this endpoint supports alongside the Messages API itself:

- Citations cover the pointers back to the catalogue.
- Structured outputs cover the fixed reply shape.
- Thinking covers the harder questions.
- Prompt caching covers the repeated catalogue text.

Prompt caching comes with a limit. Only explicit cache breakpoints, which the developer places in the request, work on `bedrock-runtime`. Automatic prompt caching through the top-level `cache_control` field is not supported there.